**Do I need separate functions for the first Claude request and the fallback credit retries? The first call has no token, so I'm unsure what to pass.**

One helper covers both in the Python SDK. `anthropic.omit` leaves a parameter out of the request, so `token or anthropic.omit` sends `fallback_credit_token` only when you have one:

```python
def send(model, messages, token=None):
    return client.beta.messages.create(
        model=model,
        max_tokens=1024,
        cache_control={"type": "ephemeral"},
        messages=messages,
        fallback_credit_token=token or anthropic.omit,
        betas=["fallback-credit-2026-07-01"],
    )
```

Call `send("claude-opus-5-5", messages)` for the original request and `send("claude-opus-4-8", messages, token)` for a retry after a refusal. Fallback credit is a beta feature that bills a retry on another model at cache read prices when it carries the refusal's token. A retry sent through this helper without a token is billed at the normal price.